# How to Prepare a Zoom Electron Meeting SDK App for Rollout

These steps follow the advice in the Electron Meeting SDK troubleshooting notes of the Zoom plugin for Claude, a partner-built plugin in the `anthropics/knowledge-work-plugins` repository.

**Step 1: Confirm the Electron version against official guidance.** The plugin's notes found that the SDK package README gives conflicting Electron versions. Treat the version text in the sample README as inconsistent. Before rollout, validate your choice against the official current compatibility guidance.

**Step 2: Fix the build environment in place.** The notes report that the sample package mentions build issues with newer Python, related to distutils, and that it suggests older Python versions. The plugin's response is to pin build environment versions in CI (continuous integration, the automated system that builds your code). Pinning means specifying the versions explicitly so that they do not change between builds.

**Step 3: Write the toolchain down.** Alongside the pinned versions, document the exact toolchain that was used for your release branch.

**Step 4: Check capabilities while the app runs.** Multiple module docs carry "not supported" notes, the plugin observes, and whether they apply depends on the platform, the account or the meeting context. Gate each such feature with a runtime capability check, which is a test made during execution of whether the feature can be used.

**Step 5: Handle the unsupported case.** When a check shows that a feature is unavailable, fail gracefully, so that the app handles the missing feature in a controlled way.